Hash tiles and entry bundles are the two binary resources of the Access Transparency transparency log (beta), both returned by the Compliance API as `application/octet-stream` in the form that tlog-tiles specifies. A hash tile, at `GET /v1/compliance/transparency_log/tile/{level}/{index}`, consists of concatenated 32-byte SHA-256 hashes and is the unit from which tlog-tiles clients compute proofs themselves. An entry bundle, at `GET /v1/compliance/transparency_log/tile/entries/{index}`, consists of consecutive leaf entries, each preceded by its length as a big-endian `uint16`.